A QA engineer testing a hotel booking site asks a browser agent which requests the checkout tab made, and the list comes back empty. She wonders whether the page sent nothing at all.

In the beta Messages API of the Claude Platform, that list comes from the browser toolset's `read_network` tool, whose input type is `BetaBrowserReadNetworkInput`. It returns one line per network request, giving the method, URL, status, MIME type and timing. The record only covers requests made since the driver attached to the tab and since the last read. Her checkout tab was already open before the driver attached, and for a tab that predates attach, an empty result does not mean there was no traffic.

```json
{
  "type": "tool_use",
  "id": "call_01",
  "name": "read_network",
  "toolset_name": "browser",
  "input": {}
}
```